**`agent.custom_tool_use` events**

`agent.custom_tool_use` is the event through which Claude's Managed Agents deliver a call to a custom tool, meaning a tool that the developer defines. Such tools are declared on the agent with `type` set to `"custom"`. For an allowed call, the application responds by sending a `user.custom_tool_result` event. The Messages API uses different names for these steps: `tool_use` blocks for calls and `tool_result` blocks for results.